**Questions and answers: is more effort worth paying for?**

These answers draw on Anthropic's September 2026 article "Reducing cost and improving performance with Claude Platform."

*What does effort change?* It tells Claude "how hard to work." Low effort generally gets Claude to a conclusion faster, and high effort has it deliberate, verify and explore alternatives first.

*Can higher effort pay off?* On FrontierCode Diamond (the hardest 50 tasks), Anthropic measured Claude Fable 5 at 11.5% for $5.35 per task at low effort and 30.9% for $19.00 at max effort. The score rose about 2.7x, or 19 points, while cost rose about 3.5x.

*Is max effort always the best step?* No. Claude Fable 5.1 on Humanity's Last Exam (without tools) climbed from about 53% at about $0.30 per question at low effort to about 61% at about $2.23 at max. The last step to max cost 46% more for about half a point, which was within run-to-run noise.

*How can a team tell which case applies?* Anthropic recommends measuring the application across a sweep of effort levels. If the evaluation is not saturated and the performance-cost curve is flat, the task is probably not bound by thinking compute and more effort is not beneficial.

*Is effort the only lever?* No. When Anthropic ran the Claude Code audit command `/claude-api cost-optimize` from an Opus 5.5 baseline, SWE-bench Verified already used prompt caching, and medium effort plus output constrained to a few concise sentences cut cost ~24%. OfficeQA Pro fell ~72%, with no significant score change, through the Batch API and trimming oversized documents to their most relevant sections.